The `server/discover` response in the Model Context Protocol (MCP), version `2026-07-28`, is typically cacheable. It reports a server's identity, capabilities and supported protocol versions, and a client can reuse it instead of running the discovery flow for every request. A sample response carries the caching fields `"ttlMs": 3600000`, a freshness hint in milliseconds, and `"cacheScope": "public"`, which indicates who may reuse it.